# Decision guide: how should a PreSkillShellCommand hook refuse?

Claude Code (v2.1.332 or later) fires `PreSkillShellCommand` before each injected command, meaning a shell command that runs while a skill or command loads. A hook that objects has three choices to make.

## Drop one command or stop the skill?

**Drop one command** when the skill remains useful without it. The skill loads, the command is skipped, and Claude sees `[not run: blocked by hook: <reason>]` where the output would have been.

**Stop the skill** by returning `continue: false` when none of it should proceed. The invocation fails with `Operation stopped by hook: <stopReason>`. No injected command in that skill runs, including those listed earlier in the file, because Claude Code waits for all hook answers before starting the first command.

## Which signal for a single block?

* **Exit 2** suits a plain shell script. Print the reason to stderr.
* **`permissionDecision: "deny"`** suits a script that already returns `PreToolUse`-style JSON. Put the reason in `permissionDecisionReason`.
* **Top-level `decision: "block"`** pairs with the `reason` field:

```json
{
  "decision": "block",
  "reason": "Destructive command blocked by hook"
}
```

Don't rely on the reason being read during a Remote Control connection. The block holds, but neither you nor Claude sees the reason, and it can be found in the debug log.

## What if the hook itself breaks?

For `command`, `http`, and `mcp_tool` hooks, a failure (exiting 1 without JSON output, for example) or a timeout lets the command through unless the hook is one whose failure blocks the action. A hook that only logs can accept that. A hook that has to block should set `onFailure: "block"`. One case differs by default: once Claude has run code in a Code Mode session, a timeout blocks the command.